Thesis season has Amara, a graduate student in history, talking with Claude for long stretches about archive notes and chapter drafts. She would like room to use it more, and she wants to be nearer the front of the line when many people are using Claude at the same time. A friend who programs suggests getting an API key.

What Amara is describing is a Claude paid plan. Paid plans come with enhanced features such as more usage and priority access during high-traffic periods, along with access to Claude on the web, desktop, and mobile. Subscribing addresses both of her wishes.

An API key serves another purpose. It comes from the Claude Console, the developer platform for building applications and integrations on Claude models. The Console is a separate product, and Claude API usage is billed separately from a paid chat subscription.